**Q: If I give my Claude Managed Agents agent a tool that I wrote myself, who actually executes it?**

Your own code does. In Claude Managed Agents (beta), a tool of this kind is called a custom tool, and the exchange runs over two events. When the agent wants the tool, it emits an `agent.custom_tool_use` event. It then waits until a matching `user.custom_tool_result` event arrives from your side.

For an order lookup tool, that means your program picks up the `agent.custom_tool_use` event, queries the order system, and posts the answer as the `user.custom_tool_result`. If you run a self-hosted sandbox, the worker process inside that sandbox can be the program that does this.